Hannah, a finance controller at a furniture maker, is curious about letting Claude touch the payroll system but does not want her first experiment to change a real pay run. She would also like her analyst to look things up without being able to edit them.

The Check server for Claude, which connects Claude to the Check Payroll API, has three features that address this. According to its Claude marketplace listing, a separate sandbox endpoint is available for safe testing, so Hannah can try the connection there first. The server also supports a read-only mode, which suits her analyst. Finally, it supports per-toolset filtering for scoped access, which lets access be limited to particular toolsets. That filter matters because the listing counts over 270 tools across 18+ toolsets.